**For alerting, I want to route failed deployment runs by cause. Is there something machine-readable, or must I parse a message string?**

Branch on `error.type`. In Claude Managed Agents (beta), a failed deployment run, the record of a scheduled deployment's trigger attempt, includes an `error` whose `type` says why session creation was rejected. Examples are `environment_archived_error`, `agent_archived_error` and `session_rate_limited_error`. A `message` comes with it:

```json
{
  "type": "environment_archived_error",
  "message": "environment `env_01abc` is archived"
}
```

Use `type` for routing and put `message` in the alert text, since here it names the archived environment. Those three types are examples rather than a complete list, so give your router a default branch for any other value.